**Worked Example: Choosing a Next Video with the vidIQ Plugin**

Suppose a YouTube creator has added the vidIQ plugin from the Claude plugin marketplace and wants to decide what to make next. According to its listing, the plugin draws on live vidIQ creator intelligence for research into YouTube and short-form video, for performance analysis, and for stronger content decisions. The sequence below is one possible way to combine three of its components for a channel that has been authorized.

**Step 1: Review the competition.** The creator starts with `vidiq-competitor-watchlist`, which audits the channel's competitor watchlist. It identifies direct competitors and format references, and it discovers emerging channels. It may propose follow or unfollow changes, and the ones it executes are those that the creator explicitly approves.

**Step 2: Rank the ideas.** Next comes `vidiq-next-video-planner`, which ranks original opportunities for the authorized channel's next video. The ranking rests on channel fit, competitors, outliers, search demand, and trend timing. Topic selection and evidence-based briefs are the uses that its description names, so the creator picks a topic here.

**Step 3: Find the audience's own words.** With a topic chosen, the creator turns to `vidiq-comment-insights`. From YouTube comments it finds deidentified phrases that viewers use, the questions they ask, the objections they raise, and the outcomes they want, with transcripts as creator context. The creator uses these findings when working on the hook, the title, and the script. The same component is also meant for audience research and for offers.